Yusuf, a backend developer at a language school, wants quicker lesson-plan research from several Claude agents. He opened the Claude Cookbook's notebook "Multi-agent teams under latency pressure and budgets" and got lost in how the lead spawns helpers and trades messages with them. He also wondered whether the code was a finished solution.

The orchestration is covered in a different cookbook, Async multi-agent orchestration. The latency notebook's message hub, messaging tools, spawn tools and agent loop follow it, so Yusuf should start there while the shape is unfamiliar.

As for the latency notebook's Python code, it is offered as a starting point for your own experiments with latency incentives, meaning a shared clock plus either a time-matters sentence or a time budget. These are a newly emerging way to steer Claude. The notebook defaults to `claude-fable-5-1` and is not fully tested on Claude Opus 5 and earlier.